`tunnel-client` runs inside the customer's network, connects out to Anthropic, and stays connected. That standing connection is the entry point of a Claude Enterprise MCP tunnel. When a member uses the connector in claude.ai, Claude's request reaches the tunnel client encrypted and is passed on, still encrypted, to the proxy. The proxy decrypts it, finds the route, and sends it to the Model Context Protocol (MCP) server. The response retraces those hops back to Claude.